**Quick rundown of what each role in a Claude Console organization is allowed to do?**

All five organization-level roles can use the playground. They differ in what comes on top of it:

| Role | Beyond the playground |
| --- | --- |
| `user` | Nothing more |
| `claude_code_user` | Claude Code |
| `developer` | Managing API keys |
| `billing` | Managing billing details |
| `admin` | Everything listed above, plus managing users |

Only `admin` combines the permissions, so a person who has to handle both API keys and billing details needs that role. The list holds for Claude Console organizations only. Claude Enterprise organizations use another set of roles, with owners and a primary owner among them.